A workplace strategist is preparing a floor reshuffle and has been asked by his technical counterpart which operations the AI assistant has for dividing space and assigning seats. He needs a list of exact names to send over.

The Robin (Workplace) integration, which connects Claude to the Robin workplace platform, lists planning tools that include these:

```
graphql-mcp-server-create-stack-plan
graphql-mcp-server-add-stack-plan-variation
graphql-mcp-server-discard-stack-plan
graphql-mcp-server-create-allocation
graphql-mcp-server-create-building-draft
graphql-mcp-server-assign-people
graphql-mcp-server-get-draft-assignments
```

Two terms recur in these names. A stack plan comes from stack planning, which shows how a building's desks divide across floors and departments and can save alternative options. A draft comes from scenario planning, which prepares seat assignments on a building's floor plan without touching the live plan. Both planning features are for workplace teams with Robin's planning permissions, so the strategist needs those permissions to use them.